A build engineer needs an unattended job to reach Claude through Google Cloud. Nobody is there to sign in, and she prefers settings written on the command line over exported variables.

The `ant` CLI, the official Claude Platform command-line tool, covers both wishes for Claude Models on Google Cloud (Anthropic managed). It uses whatever credentials Google's Application Default Credentials find, and that includes a service account key named by `GOOGLE_APPLICATION_CREDENTIALS`. Three flags carry the settings:

- `--google-cloud-project` names the project. It defaults to the project that the Google credentials carry.
- `--google-cloud-workspace-id` names the workspace, a `wrkspc_...` ID.
- `--google-cloud-location` sets the location, and its default is `global`.

She points `GOOGLE_APPLICATION_CREDENTIALS` at the service account key and passes the workspace flag. She adds the project or location flag only when the defaults don't suit the job.